Mei, a graduate student building a lab dashboard that renders inside a chat client, has created the object that represents her UI. Now she wonders whether to open the link to the chat client on every button press or only at startup.

Her dashboard is an MCP App, an interactive UI served by a Model Context Protocol server and rendered by a host application. The method that establishes communication with the host is `app.connect()`, called on the `App` instance from `@modelcontextprotocol/ext-apps`. It should be called once, when the app initializes. Creating the instance and connecting are separate steps in the TypeScript module:

```typescript
import { App } from "@modelcontextprotocol/ext-apps";

const app = new App({ name: "Get Time App", version: "1.0.0" });

// Establish communication with the host
app.connect();
```

So Mei puts the call near the top of her module and leaves it out of her click handlers.